`organization_id` is an optional query parameter on the Claude API's Get Connector Request Block endpoint, with one exception: a key that has no organization of its own must always pass it. The value is the organization's UUID or its `org_`-prefixed ID. Get Connector Request Block retrieves the block that stops members from asking for one directory connector. It is part of the beta Connectors API, which Claude Enterprise organizations can use and which Claude Platform (Claude Console) organizations and organizations with HIPAA readiness enabled cannot.